**New projects experience: conditions that block a Compliance API delete**

Projects in the new projects experience get a 409 from `DELETE /v1/compliance/apps/projects/{project_id}` under any of three conditions:

- The project contains a session that the endpoint cannot delete, such as a thread connected to the owner's computer or a thread session that another user owns or started.
- A chat is connected to the owner's computer.
- The project has more than 5,000 sessions.

The refused Claude Compliance API request deletes nothing, and retries get the same response until the cause is removed. Sessions deleted by an earlier request for the project stay deleted.